Anthropic's Claude Cowork deployment guide summarizes the evolution of AI at work in a table with three stages. Claude, in 2023, is labeled "Collaborate with Claude": ask questions, get answers. Claude Code, in 2025, is labeled "Build with Claude": accelerate development cycles and ship faster. Claude Cowork, in 2026, is labeled "Delegate to Claude," connecting to the desktop and files for end-to-end task completion.